**Q: Non-blocking check with the Managed Agents work poller in Go. Zero for `BlockMs`?**

Pass a null value instead. `BlockMs` sets how many milliseconds each poll of a self-hosted environment's work queue waits for work, and numeric values must be between 1 and 999, so zero is out of range. The default is a 999ms long-poll. For a non-blocking check, each SDK has its own null spelling:

- **Go:** set `BlockMs` to `param.Null[int64]()` for `environments.NewWorkPoller()`.
- **Python:** set `block_ms` to `None` for `work.poller()`.
- **TypeScript:** set `blockMs` to `null` for `new WorkPoller()`.

Leaving the option out is different from passing null, since omission gives you the long-poll. These helpers belong to Managed Agents self-hosted sandboxes, which are in beta.